**The user decides whether a demand is material**

Whether a demand letter is material enough to be tracked as a matter is left to the user, and the user's answer is what stands as the record. To support that decision, Claude is told to show three things: what the materiality heuristic concluded, a reason in one sentence, and a yes or no default on creating a tracked matter. The default is only a suggestion that the user can accept or decline. This arrangement comes from the `/demand-draft` skill in the litigation-legal plugin of Anthropic's claude-for-legal repository, which does not itself decide materiality.